A QA tester inherits a routing prompt that several teams have edited over time. Some lines appear to contradict each other, and she wants examples of what an audit should catch.

The single loop plan in the support-desk example of Anthropic's single-agent-loop-kit repository ("as-tool" run, audited 2026-10-09) flagged router rules that conflict or have aged. The orders team's "always call orders before shipping" stood against the shipping team's "route to shipping first" for delivery timing. Shipping refuses without a tracking id, so the second rule cannot be followed as written, and merging orders with shipping removes both.

The returns team's "route to returns even if they also ask about something else" invites dropping the other half of a two-part request. The plan also flagged "Think step by step" in `router.md:4` and `returns.md:4`, which it says was written for older models.